**Am I right that the clinical-trial-protocol skill tracks every protocol deviation but reserves CAPA for the ones that keep happening?**

Yes. Under the quality control (QC) procedures of Section 10.8, the skill in Anthropic's anthropics/life-sciences repository has all deviations documented and tracked, and it calls for corrective and preventive actions (CAPA) for recurring deviations. The QC procedures also include automated range, consistency and logic edit checks in the electronic case report form (eCRF), plus query management and resolution: the system generates queries for out-of-range or inconsistent data, and the site provides corrections or explanations. Quality metrics, namely query rates, deviation rates, enrollment rates and monitoring findings, are tracked over time and reviewed at study team meetings.